`/claude-api latency-optimize` accepts a request to work alone, for example:

```
/claude-api latency-optimize find what you can, I'm out for two hours, keep it under fifty dollars
```

It asks no questions, since nobody is there to answer. The fifty dollars count as consent to spend on Claude API calls up to that amount and no further, and the two hours are a limit as well. Any assumptions it makes along the way are written into the report.